**I'm fairly new to Claude Code. If I add the Circleback plugin, what can I actually look up while I'm in the middle of coding?**

Four kinds of lookup are named in Circleback's listing in the Claude plugin marketplace. You can access meeting transcripts, search through your emails, look up calendar events, and find information about people and companies you have interacted with. The listing says all of this happens "without leaving your development workflow." Suppose you are partway through a feature and can't remember what was said about it on a call. With the Circleback plugin, you can pull up that meeting's transcript or search your email for the related thread from inside Claude Code, then carry on with the work.